A product manager for a household organizer app wonders whether users must type something like "public: no" for a note to stay hidden, or whether plain phrasing will do.

The test run in the Claude Cookbook's Pydantic tool use recipe (April 12, 2024) shows a parameter inferred from everyday wording. The recipe's Python code calls the Claude API with the model set to `claude-opus-5-5` and offers a `save_note` tool with a boolean `is_public` field. The user asked to save a "private note" with text, an author and priority 4, never naming that field. Claude's tool input was:

```python
{'note': 'Remember to buy milk and eggs.',
 'author': {'name': 'John Doe', 'email': 'johndoe@gmail.com'},
 'is_public': False, 'priority': 4}
```

Claude's reasoning text said that `is_public` could be inferred as false from the phrase "private note". This was a single recorded run, and the recipe still validates the input with Pydantic models before saving.